`traces.max_content_bytes` on a Claude API telemetry destination (beta, for OpenTelemetry export) sets the most bytes of content that a single exported span can contain. It accepts values from 1 up to the API's maximum. With `null`, or with the field omitted on create, the destination sets no bound of its own and only the API's maximum applies. A value above the maximum produces an error that states the maximum.

```json
{"traces": {"max_content_bytes": 1000}}
```